**How often to recheck approved MCP servers**

Once a quarter is the schedule that Anthropic recommends for reviewing every Model Context Protocol (MCP) server an organization has approved for Claude Code. Reviewers look at whether vendors have changed their security practices, and they check for vulnerability reports and security updates. Because security standards evolve, the integration lifecycle should include plans to deprecate tools that do not meet them. The guide "Scaling agentic coding across your organization" groups this advice under regular security audits.